# How to check Claude Code 2.1.330 before an organization-wide rollout

Claude Code 2.1.330, released on November 20, 2026, changed several things that an administrator should test on one machine first. Run `claude --version` to confirm which version that machine has.

**1. Sign in.** For organizations managed in Anthropic's Enterprise Admin Console, this release added sign-in support. Run:

```bash
claude auth login
```

Once the login finishes, Claude Code takes on the settings your organization defined and works through the cloud provider or gateway your organization uses.

**2. Have a fallback for the sign-in link.** The same release made the claude.ai sign-in link much shorter. If the short link opens to an error, or if an onboarding script reads values out of the link, ask for the full one with the environment variable that 2.1.330 added:

```bash
CLAUDE_CODE_FULL_SIGN_IN_LINK=1 claude auth login
```

**3. Review your connector blocks.** `deniedMcpServers` is the list of MCP servers that are blocked. Version 2.1.330 narrowed what a name entry does there: it hides the one claude.ai connector with that name and leaves other connectors at the same URL visible. If you meant to block every connector at that address, deny the exact URL.

**4. Decide whether runner transcripts need diffs.** On self-hosted runners, 2.1.330 changed Bash commands to skip the file diff whenever nothing needs it, so a transcript may show a command without the diff of what it edited. To get a diff every time, put this in managed settings:

```json
{
  "bashEditDiffEnabled": true
}
```